Connectors link Claude Cowork to a user's apps, services, and data sources, and Claude Cowork is most powerful when it is connected this way. Slack, Google Workspace, and M365 are examples of tools that teams already use and can connect. In an enterprise deployment, connectors give Claude the tools to do the multi-step work that users delegate to it.